**Two things that do not free a pinned variable**

An unreadable policy does not open up the environment for plugins a person installs in Claude Code. It does the opposite, since all environment variables are then treated as pinned and `user`-tier attempts to set or unset them are refused. Setting `allowModsToOverrideDenyRules` does not release pinned variables either. Both rules belong to the `env.set` handling of the built-in sec-default mod, which counts an unreadable policy as a policy in force.